**Turning off server-side checks stops being an option**

Disabling server-side safety checks for auto mode through a setting will stop having effect on February 16, 2027 in Claude Code 2.1.345 or later, Anthropic said on December 18, 2026. That date is when auto mode begins to require those checks. Operators of self-hosted runners cannot simply leave such settings in place, because Anthropic says they still have to take them out. The example Anthropic gives of this kind of setting is `CLAUDE_CODE_AUTO_MODE_SERVER=0`.